A new hire at an online tutoring company has to write the very first lines that start Zoom inside the firm's Windows app and does not know which settings to supply. The Zoom plugin's Windows Meeting SDK example, in Anthropic's knowledge-work-plugins repository, fills an `InitParam` structure and passes it to `InitSDK`:

```cpp
InitParam initParam;
initParam.strWebDomain = L"https://zoom.us";
initParam.strSupportUrl = L"https://zoom.us";
initParam.emLanguageID = LANGUAGE_English;
initParam.enableLogByDefault = true;
initParam.enableGenerateDump = true;

SDKError err = InitSDK(initParam);
if (err != SDKERR_SUCCESS) {
    std::cerr << "ERROR: InitSDK failed: " << err << std::endl;
    return false;
}
```

Both `strWebDomain` and `strSupportUrl` are set to `L"https://zoom.us"`, the language is `LANGUAGE_English`, and `enableLogByDefault` and `enableGenerateDump` are both true. The example checks that `InitSDK` returns `SDKERR_SUCCESS` and stops otherwise. Initialization is the first step in the plugin's flow, ahead of creating the auth service and authenticating.